**Preserved thinking is stable, so why would I need a beta?**

*I added `prefix_mismatch_behavior` to my usual Messages call in the SDK for Claude Sonnet 5.6 and got an error asking for a header. I thought the feature was out of beta.*

Preserved thinking itself is stable, but this particular control isn't available without a beta. `thinking.block_binding.prefix_mismatch_behavior`, which decides how the Claude API treats thinking blocks whose preceding content changed, requires `thinking-binding-controls-2026-08-01`. With an Anthropic SDK, switch to the beta Messages method and pass that beta to it. Over raw HTTP, the header is:

```text
anthropic-beta: thinking-binding-controls-2026-08-01
```

An error that keeps asking for the header after you've done this has one meaning: the header never reached the API.